**Creating request messages in Java after moving from SDK v2 to v3**

Much message-building code for the Claude API carries over to Anthropic's Java SDK v3, which sends API version `2026-10-21`. Passing a `String` to `addUserMessage`, `addAssistantMessage`, or `addSystemMessage` still works, as do `Message.toParam()` and `addMessage` with a `Message` or `MessageParam`. Code that used `MessageParam.builder()` or `toBuilder()` must change, since `MessageParam` (like `BetaMessageParam`) became a union of three role classes and lost both methods.

```java
MessageParam message = MessageParam.ofUser("Hello, Claude");
```

For the other roles, the factory methods are `ofAssistant` and `ofSystem`.